**`tool_call.input` in a Python text editor handler**

`tool_call.input` holds the parameters that Claude sent in a call to the Claude API text editor tool. A developer-written handler takes `command` and `path` from it, falling back to empty strings, then branches with `match command:` on the four commands. Each `pass` below marks where the real file operation belongs.

```python
def handle_editor_tool(tool_call):
    input_params = tool_call.input
    command = input_params.get("command", "")
    file_path = input_params.get("path", "")

    match command:
        case "view":
            # Read and return file contents
            pass
        case "str_replace":
            # Replace text in file
            pass
        case "create":
            # Create new file
            pass
        case "insert":
            # Insert text at location
            pass
```